**`openshell rule approve` and `openshell policy update`**

These two NVIDIA OpenShell commands, run at the gateway, take effect at once and with no proof against the signed ceiling in the openshell-policy reference (anthropics/claude-quickstarts). They differ in what gets recorded. `grow`, which decides agents' proposals, records an approved proposal as a grant marked `approved_by: gateway`. A `policy update` involves no proposal, so nothing records it. `verify-sandbox` checks the whole policy, however it got there, when the Claude Managed Agents session's next work item arrives.